**How can I find out what each slash command does without leaving the Claude Code panel in VS Code?**

Use the Slash commands dialog, which Claude Code 2.1.336 improved in the VS Code extension's new look (the updated appearance, as opposed to the old look). Slash commands are the commands typed with a leading slash, such as `/help`. In the improved dialog, each command says what it does.

Typing `/help` opens the dialog. If skills are what you are after, type `/skills`, which lists skills first. All three improvements, the descriptions, the `/skills` ordering and opening through `/help`, were made for the new look.